**Adding a marketplace from a local folder, a JSON file, or GitHub**

A Claude Code plugin marketplace kept in a local folder is recorded as a `directory` marketplace source, while one given as a `.json` file path becomes a `file` source; each stores its location in `path`. A marketplace on GitHub can be written as `owner/repo`, optionally followed by `@ref` or `#ref`, and is recorded as a `github` source. You don't write these objects by hand here, because `claude plugin marketplace add` infers the type from the string it receives.

```bash
claude plugin marketplace add ./my-marketplace
claude plugin marketplace add owner/repo#main
```